Letting a developer "review a long run in a minute" was the aim of one of ten ideas Claude wrote for Claude Code mods, which are plugins that use hooks and draw UI. The idea, tagged "Scrub through what Claude just did", described a timeline of edits recorded from `tool.call` and drawn through `ui.render` on `Pane` with `Button` elements. A single brief prompt then chose three ideas by number and requested zips, tests in Claude Code and screenshots. That timeline idea became Replay Theater.